Eligibility checks shrink to a small group in one situation on Claude Platform. Only the customers who keep their own safety data and review their own Safety Cases need to be eligible, while everyone else using the offering can be served with Enterprise Frontier Safeguards (EFS) too. This is the rule for an offering classified as non-promptable. A promptable offering is stricter, since it can extend EFS to eligible end customers alone.